**We use `--push-outcome-on-release` on our self-hosted runners. After applying the egress rule for the Agent Proxy, the pushes stopped arriving. What happened?**

The runner makes that push itself, and it bypasses the self-hosted Agent Proxy (public beta). Because it goes straight toward your git host, the runner egress rule blocks it. A push to your git host from a lifecycle hook meets the same block.

The fix is to have the Claude Code session push its own work rather than leaving it to the runner flag or a hook. Opening your git host in the egress rule has a cost: these pushes run as the runner's user, and any host you open for them becomes reachable by sessions as well.